The license terms for contributions to Anthropic's plugin of Claude Cowork workflows for financial advisors are set out in a document labeled v2.2. That document calls Anthropic, PBC the "Company" and names it as owner and manager of the Claude for Financial Advisors project. Its title is the Individual Contributor License Agreement, and it is stored as `CLA.md` in the `anthropics/claude-for-financial-advisors` repository on GitHub.